Marisol runs a one-person advisory practice and has three client reviews on Thursday. She has a short gap before each one and wants a single document per client that tells her what to cover.

The `pre-meeting` skill in Anthropic's Claude for Financial Advisors plugin (GitHub repository anthropics/claude-for-financial-advisors) is written for this job. It prepares a complete client review meeting prep document for a financial advisor, with an agenda, talking points and action items. It works for whatever timeframe the review covers: quarterly, annual or ad hoc. The skill states its goal as a document "an advisor can read in 10 minutes and walk into the meeting confident."

Marisol gives it a household name or email and the timeframe, and it assembles the document from her firm's connected systems. Under the plugin's design, Claude gathers and organizes the information, while Marisol exercises judgment and gives the advice.